**Q: How do I show people what to type after my Claude Code slash command's name?**

Use the `argument-hint` field in the command's YAML frontmatter, the metadata block at the top of the file. The frontmatter reference in Anthropic's plugin-dev plugin describes its purpose as documenting expected arguments for users and autocomplete. It is an optional string and has no default.

The general form lists the arguments in brackets:

```yaml
argument-hint: [arg1] [arg2] [optional-arg]
```

A command that takes a single pull request number would declare:

```yaml
argument-hint: [pr-number]
```

One that needs two values could declare:

```yaml
argument-hint: [environment] [version]
```